**Briefing for Budget Owners: Higgsfield AI on the Claude Marketplace**

**What it is.** Higgsfield AI is listed on the Claude Marketplace as an "AI creative production platform" that is "Powered by Claude". Its intended users are marketing teams, agencies, and filmmakers. Creators and marketing teams give it creative briefs, and it turns them into videos, images, and ads.

**How it is bought.** The product is available through the Claude Marketplace. An organization that already has an Anthropic commitment can apply that commitment to the purchase. The listing invites organizations to get in touch to find the right path for them.

**How teams and spending are organized.** According to the listing, work in Higgsfield sits in shared projects that have clear roles and pooled credits, meaning that members draw on a common supply of credits. Credit usage can be tracked along three lines:

- by project
- by model
- by team member

The stated purpose of this tracking is to show a team where its budget goes.

**How it handles growth.** For teams whose content demands are rising, Higgsfield offers dedicated GPU capacity. A GPU is a graphics processing unit, a kind of computing hardware. The listing says that this capacity gives a team room to produce more ads and more creative variations across its campaigns.